**The read limit of a `Timeout` object in the Anthropic Java SDK**

The read limit of a `Timeout` object sets how long a started stream may go without data before the Anthropic Java SDK fails it. Left alone, that period is 5 minutes. To change it, build the object and pass it as the `timeout` of the streaming Claude API request:

```java
Timeout.builder().read(Duration.ofMinutes(15)).build()
```

This example permits 15 minutes with no data. Supplying `Duration.ZERO` to `read` removes the limit altogether.